Rashid put a tight weekly dollar limit on the communications office's organization. A few days later he notices that some of its staff are using Claude all day without the limit ever stopping them, and he wonders whether the setting saved properly.

The limit he set is a **spend cap** in Claude for Government, and it does not measure all activity. Spend caps apply only to usage on self-managed seat tiers, which draws from the billing account's credit balance. Usage on Anthropic-managed seat tiers is paid for by the seat price, so it never comes out of the balance and is not counted against a cap. If those busy staff members are on an Anthropic-managed tier, their work adds nothing toward the 7-day cap. Rashid should size each cap around the organization's self-managed usage.